**What response should I expect from the "is access on?" test request if Anthropic hasn't enabled ZDR for us yet?**

Expect a failure. You send one request through the workspace for eligible end customers to a model that your terms cover, and until zero data retention (ZDR) access is on, it returns a `404` or the model-specific data retention `400` error.

Don't turn on 30-day retention in that workspace to clear the error; that workspace is the one that shouldn't have standard retention. Contact your Anthropic account team if the error continues, or if the workspace turns out to have standard data retention. This test is for the Claude API, Claude Platform on AWS, and Claude Models on Google Cloud (Anthropic managed).